The HubSpot Pipelines API manages pipelines and their stages for two CRM object types: `{type}` in its paths is either `deals` or `tickets`. `GET /crm/v3/pipelines/{type}` returns all pipelines along with their stages. A `POST` to the same path creates a pipeline from a `label`, a `displayOrder` and `stages`. One pipeline's stages sit under its `/stages` subpath, which accepts `GET` and `POST`. The HubSpot plugin in `anthropics/claude-tag-plugins` lists these endpoints in its API reference.

```
GET  /crm/v3/pipelines/{type}
POST /crm/v3/pipelines/{type}
Body: {label, displayOrder, stages}
GET / POST /crm/v3/pipelines/{type}/{id}/stages
```